**I'm nervous about setting `serve: false` for the console on our self-hosted Claude Managed Agents server. Production apps have agents on it. Will they break?**

They won't break because the console is off. The console is the webpage that the server offers for working with agents in a browser, and the setting changes only whether the server serves that page. Agents and sessions keep working through the API.

The setting lives in the `console` section of the settings file:

```yaml
console:
  serve: false
```

Plan for one operational step: the change is followed by a restart of your servers. After that, people lose the browser page, while code calling the self-hosted server's API carries on.